The operations lead at a shipping company is writing a runbook for the link between Claude Enterprise and an internal parcel tracking server. His first draft treats every token as permanent and assumes the deployment can grow without a ceiling.

Both assumptions need correcting. MCP tunnels in Claude Enterprise rely on credentials with set lifetimes, and the feature has maximum limits. A credential installed today will not last indefinitely, and growth plans have to fit within the maximums.

He should take the actual lifetimes and maximums from the Limits and credentials reference at https://platform.claude.com/docs/en/agents-and-tools/mcp-tunnels/claude-enterprise/limits and record them in the runbook. For following the dates on which tokens and certificates expire, the Expiry and renewal guide is at https://platform.claude.com/docs/en/agents-and-tools/mcp-tunnels/claude-enterprise/maintain.